**Fixing a retry blocked by variant fields**

Extra request fields can keep a `fallback_credit_token` from redeeming in the beta Claude Messages API, producing a `not_applied` status with reason `variant_fields_present`. The charge for that served retry is the normal price and will not be revised afterward. Redemption remains possible, though, if the request is corrected and sent again before the token's five minutes run out. The fields to drop are named only from your own request, and the API lists them in `remove_to_redeem` under `usage.fallback_credit.status`.